The treasurer of an amateur astronomy club asks why the organization's monthly spending total is climbing when the club's stargazing-forecast bot "hasn't cost anything yet." The bot's developer had told him that it runs entirely on the Claude API credits included with her Claude Ultra plan.

Both statements hold. Usage paid for with Max, Ultra, or Team plan credits counts toward the Claude Console organization's monthly spend cap, the ceiling on what the organization can spend in a calendar month. The included credits determine what pays for requests, and they don't change how rate limits and spend limits work.

When the developer works out how much room the bot has left under the cap, she has to include the usage covered by plan credits along with any usage paid from purchased credits.